A privacy officer at a regional health system learns that its teams now work across several Anthropic organizations: a HIPAA-ready API organization for production and a standard API organization for experiments. A researcher has access to both and asks whether it matters which one receives patient data. It does, and keeping them straight is the health system's job. When teams use multiple organizations with different coverage under Anthropic's Business Associate Agreement (BAA), the customer is responsible for ensuring that protected health information (PHI) is submitted only through Eligible Services, the configurations that the BAA covers, set up according to the Implementation Guide for HIPAA Entities. Here the HIPAA-ready API qualifies, while a standard API organization without zero data retention or the HIPAA configuration does not, so the researcher must keep PHI out of the experimental one.